**One repo, one Claude API key, two features: a support widget people type into and a scheduled job that summarizes tickets every night. I'd like to hand in a single latency report with one headline figure. Any objection?**

Yes: one blended number across those two paths misleads. An interactive path and a nightly job are different kinds of traffic, so keep them apart at every stage. Profile each one, rank the candidate changes for each one, and report each one separately.

The rankings can differ in practice. If the widget doesn't stream yet, streaming is worth proposing there because someone watches the reply arrive, whereas it has no place on the list for the nightly job. An application with only one kind of traffic needs no such split.